Reading and replying are separate permissions in the beta Safety Cases API on Claude Platform, yet one credential carries both. Fetching a list of Safety Cases or Safety Notices, or reading one, falls under `read:compliance_review_cases`. Answering a Safety Case falls under `write:compliance_review_cases`. An organization admin who creates a Console Admin API key during the period when the API is available to the organization finds both scopes already on it.